Documents, presentations, and visual work no longer needed a place of their own in Claude as of September 16, 2026, Anthropic said. Three products covered those outputs: Claude Docs and Claude Slides, both new that day, and the existing Claude Design, which became usable within a conversation. Anthropic offered the three as betas limited to paid plans, and left the timing of activation in Enterprise organizations to their admins.